# Moving a Claude Code conversation to the background

A background session in Claude Code is a full conversation that keeps running with no terminal attached. You can send an interactive session there with `←` or with the `/background` command, and you manage it afterward in agent view, the research-preview screen opened with `claude agents`. Several releases refined what happens at the moment of the move.

**The key press.** Claude Code v2.1.337 made a single press of `←` open agent view right after you empty the prompt or move through prompt history. Earlier versions asked for a second press as confirmation in those situations.

**Input caught in the move.** From v2.1.296, a prompt or a `!` shell command entered while the session was moving got stopped or left unsent, and its text stayed in prompt history. Older builds let the response or command continue out of sight, and a prompt sent just after `←` could run twice, the second time unseen. A prompt typed while `SessionStart` hooks were still running vanished entirely on those builds: it was neither sent nor recorded in history.

**Active watches.** Release v2.1.331 made `/background` leave a session where it is while a `/ship` or `/steward` watch is on. Previously the session moved and the watch ended. The same release stopped such a watch from starting inside a background session, which had been possible before.

**Settings restrictions.** With v2.1.281, a `--setting-sources` restriction began following a session backgrounded with `←` or `/bg`, and it also reached sessions dispatched from agent view. Before that version, the spawned session loaded every settings source regardless of the restriction.